**Q: Can a customer bucket setup for EFS be done without anyone opening the Claude Console?**

Not entirely. You can register a customer's Enterprise Frontier Safeguards (EFS) bucket with the Admin API, but what the customer runs still comes from the Claude Console. For Amazon S3, get the setup file and its commands there. For Google Cloud Storage, get the Terraform file and the two `terraform` commands, which carry the customer's user profile ID. Plan a Console visit after your `POST /v1/organizations/external_storage` call, then pass those materials to the customer to run. A Google Cloud Storage customer also needs the Cloud Storage setup steps.